An agent system on Claude Fable 5.2 that has become stuck may benefit from a restart after its notes and memory are cut down. The cleanup is better done ahead of migration: drop warnings that have lost their justification, and give each absolute rule a stated scope and reason. Such warnings pile up gradually in instruction files, notes, and memory files, and some may have been written by the model rather than a person.